Three ideas sit on the whiteboard for a restaurant-menu translator that calls Claude: delete half the system prompt, drop the effort setting one notch, or move to a smaller model. The team plans careful testing for the model change and intends to ship the other two as "harmless."

An eval-driven cost-reduction search grants no such shortcut. A prompt edit, an effort cut and a model swap are all candidate changes, and each faces the same three adoption gates, registered before round 1. Its held-out score must stay within a named band of the incumbent, meaning the configuration running today. It must be strictly cheaper beyond a registered margin at the stated pricing basis. The mechanism predicted for its saving must show up in the measurements. The team should also move one lever per round, so that each win or regression can be traced to one change.